Priya runs desktop IT at a design agency. She switched on a setting so that Claude Desktop could pass policy to the Claude Code sessions it starts, and she assumed that only Claude Desktop gained that ability. Then a colleague mentioned that his in-house automation tool also launches Claude Code.

The setting is `parentSettingsBehavior: "merge"` in Claude Code managed settings, and it is not specific to Claude Desktop. Parent settings are the settings that an app passes when it starts Claude Code. Once the merge opt-in is deployed, any host process that launches Claude Code can supply them, including an Agent SDK application or an IDE extension.

Priya should treat every such host as a possible policy source. To keep what hosts supply as close to restriction-only as Claude Code supports, she adds the five `allowManaged*Only` locks and their allowlists to the same sources that carry the opt-in.